# How to look up your organization's rate limits for one model

These steps use curl and jq with the Claude API's List Organization Rate Limits endpoint, which belongs to the beta organization API.

**1. Confirm that the plain request works.** Authenticate with your API key as a bearer token. The `anthropic-version` header is optional on this endpoint.

```bash
curl https://api.anthropic.com/v1/organizations/rate_limits \
    -H 'anthropic-version: 2026-10-21' \
    -H "Authorization: Bearer $ANTHROPIC_API_KEY"
```

**2. Add the `model` query parameter.** It narrows the response to the one entry that contains the model you name. Put either a full model name or an alias in `$MODEL`, since both are accepted.

```bash
curl "https://api.anthropic.com/v1/organizations/rate_limits?model=$MODEL" \
    -H 'anthropic-version: 2026-10-21' \
    -H "Authorization: Bearer $ANTHROPIC_API_KEY" \
  | jq '.data[0] | {models, limits}'
```

Expect a 404 in two cases: the model is not found, or it has no rate limits for your organization.

**3. Read `limits`.** This array holds `BetaOrganizationRateLimitValue` objects. In each one, `type` is a string that names the limiter and `value` is the number configured for it. Two examples of limiter types are `requests_per_minute` and `input_tokens_per_minute_cache_aware`.

**4. Read `models`.** Here you see every model name, aliases included, to which the entry's limits apply. The array covers only models that your organization has access to, so a colleague in a different organization may get a different list. If you drop the `model` filter and list everything, entries whose `group.type` is anything other than `"model_group"` show `models` as `null`.